# Handover note for the new owner of our Linked billing app

You now hold the Admin role for the app through which customers link their organizations so that we can bill Claude API requests to them. The feature is Linked billing, part of Claude Platform OAuth, which is in beta and can change. Four situations have no quick fix in the Claude Console.

**A Not approved result.** When Anthropic declines the app, or a change to it, you can't publish again yourself. Editing the app doesn't queue a fresh review either. The way to get another review is to ask Anthropic support.

**No DNS record on offer.** The **Prove your domain** dialog box normally gives you a TXT record. It can show a message in that spot, for instance that the organization already has 20 domain names. You can't continue until the cause is resolved, and Anthropic support can help.

**The delete control.** It appears in two places. One is **Delete** in the app's row menu on the OAuth apps page. The other is on the app's **Settings** tab: save or discard unsaved changes, click **Delete app** under **Danger zone**, and confirm with **Delete app**.

**The aftermath of deletion.** Nothing restores a deleted app. Every customer is unlinked, every OAuth token is revoked, the client ID stops working, and requests that bill a customer are refused. Customers get no email from Anthropic, so the warning has to come from us, beforehand. A replacement app would begin in testing under a new client ID, each customer would have to link it, and their spend caps wouldn't transfer.

The first two items apply because our organization isn't on invoiced billing. An organization that Anthropic invoices for API usage gets no review and proves no domain.